**Returning users: can my server skip part of the Claude sign-in flow?**

*Once somebody's account is linked, I assume later logins are shorter. Which systems are even involved?*

Three participants take part in Sign in with Claude (beta): the user's browser, your back end, and `auth.claude.com`. Your back end goes through all five steps on every click of the sign-in button, including clicks from returning users:

1. Redirect the browser with a code challenge, the hash of a random PKCE (Proof Key for Code Exchange) code verifier.
2. Check `state` and `iss` on the callback.
3. Send the code and the code verifier to `auth.claude.com`, which returns an ID token.
4. Validate the ID token.
5. Create or link the account.

Between Steps 1 and 2, the user signs in to Claude and approves your app.